A medical director at a health insurer watches her clinical reviewers work through a queue of provider requests, each asking the plan to approve a service in advance. She wants help with the review work while her staff keep the final say.

The Prior Authorization Review Skill, a Claude Code skill in Anthropic's GitHub repository anthropics/healthcare under plugins/healthcare/skills/prior-auth, is aimed at organizations like hers: Medicare Advantage, Commercial and Medicaid MCO payers. It processes incoming prior authorization requests from healthcare providers, validates medical necessity against coverage policies, and proposes decisions with documentation for a professional's sign-off.

Its README sets firm limits. The skill produces draft recommendations only, and appropriate professionals must review and confirm each one before it becomes final. Reviewers may accept, reject or override a recommendation with documented justification. The payer organization remains fully responsible for all final authorization decisions.